**A week-long report with two tags fails when one is a chat or session tag**

Seven days is too long a range for this grouping in the beta Usage and Cost Analytics API on Claude Platform (header `analytics-usage-cost-2026-08-24`):

```
group_by[]=tags.claude_apps[cost_code]
group_by[]=tags.claude_project[cost_code]
```

Pairing a chat and session tag with any other tag brings in the limits for grouping with another dimension, capping the range at 3 days, so the API answers `400`. A second departure from the project tag limits concerns projects: hourly or minute buckets aren't allowed, and only `1d` or an unset `time_bucket_width` works, when `claude_project_id` is grouped with `tags.claude_apps[<key>]`.